Every month, a platform administrator bills each department for its Claude Code usage at a rate above cost, to cover her team's support work. So far she has exported the figures and applied the markup in a spreadsheet.

The markup can go into the pricing configuration instead. Claude Code 2.1.271, released on September 14, 2026, added support for a `multiplier` above 1 for marked-up internal chargeback rates, meaning rates an organization charges its own teams above cost. The value can go up to 10.

It is accepted in two places: the `modelPricing` managed setting, and the `pricing` block of the Claude apps gateway. She sets `multiplier` in whichever of the two her organization uses. A markup of one and a half times fits within the range, while a value of 12 exceeds the limit of 10.